**Rewriting the key header on retries as well (Python)**

Retried requests pass through the same proxy as first attempts, so a proxy that reads `X-Api-Key` needs the header on all of them. With the Anthropic Python SDK on Claude API version `2026-10-21`, a function from `httpx2.Request` to `httpx2.Request` can swap the bearer header out:

```python
def send_x_api_key(request: httpx2.Request) -> httpx2.Request:
    if request.headers.get("Authorization") == f"Bearer {api_key}":
        del request.headers["Authorization"]
        request.headers["X-Api-Key"] = api_key
    return request
```

It runs on each request, retries too, when installed as the HTTP client's `auth`: `DefaultHttpxClient(auth=send_x_api_key)` for `Anthropic`, `DefaultAsyncHttpxClient(auth=send_x_api_key)` for `AsyncAnthropic`.